"Which headers go on these calls?" asks a developer at a bike-sharing startup. He has a working admin token and a terminal open, and he plans to hook up the company's Google Cloud bucket to Claude with raw HTTP requests.

He is setting up customer-owned storage for Enterprise Frontier Safeguards (EFS), a Claude Platform beta that keeps a workspace's Sealed Safety Data in a bucket in the customer's cloud account. With cURL, no client library fills in headers, so he writes them himself. Each Admin API request in the Google Cloud Storage setup carries this pair:

```
anthropic-version: 2026-10-21
anthropic-beta: efs-2026-10-01
```

Both lines belong on every request in the setup, not only on the first. Alongside them he sends his access token in the `authorization: Bearer` header. That token needs the `org:admin` scope, and its account needs the admin role.